Suppose a freight-tracking assistant types a container number into a carrier's site, and the page's address and title change once the lookup runs. Your server controls the browser and has to tell Claude about the change.

The browser use tool (`browser_toolset_20260801`, a client toolset your application executes through the Messages API) takes this report as a `browser_state` content block inside the `tool_result`. Successful results of the tab-management members (`new_tab`, `switch_tab`, `close_tab`, `list_tabs`) consist of that block. For every other member, such as `left_click` or `navigate`, it is optional.

Include it when a tab opened or closed, when a different tab became active, when a tab's title or URL changed, or when you have `state_changes` (side effects such as an opened tab or a download) to report. Whenever you send the block, `tabs` lists every open tab, including the unchanged ones.